`client.Beta.Organization.Users.List` in the Anthropic Go SDK (beta) calls GET /v1/organizations/users. It accepts an `anthropic.BetaOrganizationUserListParams` value and returns `*pagination.Page[anthropic.BetaOrganizationUser]`. Its sibling `client.Beta.Organization.Users.Remove` calls DELETE /v1/organizations/users/{user_id}. `Remove` takes a context and a user ID with no params struct, and its result is a `*anthropic.BetaOrganizationUserRemoveResponse` rather than a user object. Both methods also return an `error`.

```go
client.Beta.Organization.Users.List(ctx context.Context, query anthropic.BetaOrganizationUserListParams) (*pagination.Page[anthropic.BetaOrganizationUser], error)
client.Beta.Organization.Users.Remove(ctx context.Context, userID string) (*anthropic.BetaOrganizationUserRemoveResponse, error)
```